**Q: Streaming plain text from the Claude API flows smoothly, but tool calls come through as JSON fragments with pauses. Bug?**

That matches the expected behavior described in the evaluation in the July 2, 2024 Claude Cookbook RAG guide. A delta is an incremental update to a content block during streaming, and the two kinds carry different things. Text deltas hold direct text updates. `tool_use` deltas hold partial JSON strings, which are pieces of the tool's input.

The pauses have a known cause too. The model emits one complete key-value pair at a time, so there may be delays between `tool_use` streaming events. A gap between those events therefore doesn't by itself indicate a fault.